# Questions administrators ask about `read:org_audit`

`read:org_audit` is a scope (a permission) for Enterprise Admin API keys in Claude Enterprise. It is intended for security audits.

**Can a key with this scope change or delete anything?**
Not through this scope. It is read-only.

**Does it expose what members wrote to Claude?**
Yes, wherever the Compliance API is enabled. In that case the key reads members' chats, files, projects, artifacts, and session transcripts.

**Will it return cost reports or spend limits?**
No. Its coverage stops at user management reads, Compliance API reads, the `GET` endpoints of the Plugins API and the Connectors API (beta), and the IP allowlist read endpoint (beta). The Spend Limits API and the analytics APIs fall outside it, as do the other APIs not named here.

**I am an organization owner. Can I create such a key?**
No. Creating a key with `read:org_audit` is reserved for the primary owner. An organization owner can select only Compliance API scopes, and only on a key for their own organization.

**Our parent organization holds four linked organizations. Does a fresh key see all four?**
It does not. A newly created key with this scope reaches the one organization in which it was created.

**What about an audit key that does reach all linked organizations?**
Such a key can read the Compliance API of each linked organization. It can also read the Plugins API, but only for linked organizations that have access to that API.